Each AWS Signature Version 4 test vector in the Anthropic Sandbox Runtime repository, anthropics/sandbox-runtime, records one input and four expected results. The input, a raw HTTP request awaiting a signature, is kept in `<name>.req`. The canonical request it should yield goes in `<name>.creq`, the string to sign in `<name>.sts`, and the Authorization header in `<name>.authz`. The expected signed request is stored as `<name>.sreq`, a file that the tests leave unused. These five files together make up one vector directory under `test/fixtures/aws-sigv4-suite`.